A game studio's tools programmer has embedded a sandbox in an internal launcher. After an update, artists with huge Windows profiles complain that the launcher sits silent for minutes before anything runs.

The delay is Anthropic Sandbox Runtime (Windows alpha) refreshing the profile read grant, the on-disk read access to per-user tool directories, inside `initialize()`. On a large profile this can take minutes, and it happens once. The refresh gets the same 30 minutes as the install. A run that exceeds that rejects with `srt_win_timeout`, and no session starts. The next start skips trees already finished, though a single tree is walked again from its top.

To end the silence, the programmer passes `onWindowsProfileGrantProgress` in the options to `initialize()` and displays what it reports, so artists can see why the session has not started yet.